One team maintains two Claude Sonnet 5.5 products on the Claude API: a car-wash kiosk bot with three tools, and a laboratory assistant with drivers for several hundred instruments, few of which any session touches. Should both build their tool lists alike?

They should not. Sonnet 5.5 has preserved thinking, where changing the `tools` already sent invalidates later `thinking` blocks, and the safe approach depends on size.

For the kiosk's small fixed set, build the full `tools` array before the first request, mark tools that may not be ready with `defer_loading: true`, store the array as sent and replay it. If the tool search tool is in the request, keep unavailable tools out instead.

For the laboratory catalogue, leave not-yet-enabled drivers out. When one becomes available, append it with `defer_loading: true` and announce it with a `tool_addition` block in an appended `role: "system"` message (beta `mid-conversation-tool-changes-2026-07-01`).